A restaurant ordering platform wants the secret that Claude uses for its menu service to work for a second host too. The developer sends just the wider host list and receives a `400`:

```text
auth: must include the secret in an update that lets the credential match more requests or changes another field of auth
```

The code is `credential_auth_required`, from the Claude Tag API, a beta offered only to Claude Enterprise organizations. The update targets a credential in a Bundle, which groups Claude's repositories, plugins and credentials. Two kinds of update need the secret: one that lets the credential match more requests, and one that changes another field of `auth`. Extending `allowed_hosts` to an extra host is the first kind.

The developer resends the same update with the secret included in `auth`, a field that C# and Go spell `Auth`.